**Fields that come back with a document's text**

A TypeScript developer wants a typed definition for the reply she gets after fetching a Claude project document. In the Claude Compliance API, that information is held in the `DocumentRetrieveResponse` object, which has five fields: `id`, the project document identifier (a tagged ID); `content`, the document's text; `created_at`, the creation timestamp in date-time format; `filename`; and `user`, the creator. The first four are strings, while `user` is an object or null.

```typescript
interface DocumentRetrieveResponse {
  id: string;
  content: string;
  created_at: string; // date-time
  filename: string;
  user: { id: string; email_address: string } | null;
}
```

Her definition allows null for `user` because the field is null when the creator's account has been deleted, or when the creator is no longer a member of an organization the key may read.